**Choosing what to comment on in a Claude artifact by keyboard**

What you can target depends on the template. A Claude Slides deck offers the slide first, followed by every object on that slide, while a Claude Design design offers its artboards one at a time. Once comment mode is on (press "Comment" in the artifact panel's header), Tab steps through these targets on both Mac and Windows. Stop on the one you want and press Return, or Enter on Windows; screen reader users choose with the same key. Focus then lands in a text box named "Add a comment." View-only access doesn't allow adding comments.